**An empty `content` list on the first pause**

Sometimes Claude's very first block is still unfinished when a Claude API turn pauses, so the client has no complete block to return. The right move is to resend `messages` untouched and add only the resumption token. With Resumable Messages (beta), Python code handles this case by appending the `assistant` message only when the paused response, here called `paused`, has complete blocks.

```python
if paused.content:
    messages.append({"role": "assistant", "content": paused.content})
```